The `status` skill in Anthropic's legal-clinic plugin (claude-for-legal repository) instructs Claude to close with the next-steps decision tree, a set of options for what to do next. The tree is defined under `## Outputs` in the plugin's CLAUDE.md config file. Claude is told to customize the options to what the skill just produced. The skill describes the division of roles this way: "The tree is the output; the lawyer picks."